When two or more choices on a multiple-choice math item can be defended, the item is unanswerable as written, and the usual cause is that the correct answer depends on a property the question never mentions. The preferred fix is to state that property in the question while keeping the wrong-answer choice; deleting the choice comes second. An item with exactly one defensible choice passes. These outcomes and repairs come from Gate A, the single-answer check in Anthropic's k12-check-for-understanding skill in the repository anthropics/k12-teacher-skills.